Input validation is the next task for a parking app's backend developer, who wants to reject malformed key records before they reach the cryptography code and needs the expected format of each value.

The records are `log_keys` entries from `GET /v1/compliance/transparency_log/keys`, served by the Access Transparency transparency log (beta) through the Claude Platform Compliance API:

```json
{
  "verifier_key": "axt.anthropic.com/25f6429a-3293-49bf-afed-cb312911554b+<key_hash>+<base64 key>",
  "key_hash": "<8 lowercase hex digits>",
  "fingerprint": "<64 lowercase hex digits>",
  "algorithm": "ecdsa_p256_sha256",
  "public_key": "<base64 DER SubjectPublicKeyInfo>"
}
```

`verifier_key` is a C2SP note-verifier string of the form `<origin>+<key_hash>+<base64 key>`. `fingerprint` is the SHA-256 of the DER `SubjectPublicKeyInfo`, and `public_key` holds that structure in base64. `algorithm` names the key type, with `ecdsa_p256_sha256` and `ml_dsa_65` as examples. The validator should not fail on an unfamiliar `algorithm`. A verifier skips a key whose algorithm it does not support, and does so before parsing its `verifier_key`.